A language-learning app's team lost track of a prompt that worked well last month. Some trials happened in Claude Console, and others went through a staging server that calls the Claude API with an API key. One engineer proposes pulling the old wording and replies back through the organization's oversight tooling.

The Compliance API cannot supply them. It leaves out prompt text and model responses from Claude Console, and it likewise leaves them out for Claude API workloads that authenticate with an API key. Its content endpoints, which return chats, files, projects, project attachments and session transcripts, serve Claude Enterprise data only.

A single exception exists: a flagged message that the Safety Cases API returns. That case covers flagged messages, not the general history of a team's prompts, so the engineer should not plan a prompt-recovery script around the Compliance API.